An Agent Skill is, in Anthropic's description for developers who want full control, just a folder with a SKILL.md file in it. That file contains instructions for Claude written in Markdown. Other material can be added to the folder as well: reference files, executable scripts or code. Anthropic sums up these additions as "whatever Claude needs to do the job."